The reference custom tool loop for Claude Managed Agents in TypeScript is an event loop that answers the custom tool calls an agent makes during a session, where a custom tool is one that the client's own code runs. It is the recommended base for a client that real users depend on, if a call can need approval or can take over 325 seconds. The loop is written with the `@anthropic-ai/sdk` package and goes through the beta `client.beta.sessions` namespace.